**HIPAA eligibility of structured outputs**

Claude structured outputs are HIPAA eligible, on the condition that protected health information (PHI) stays out of JSON schema definitions. That rules out PHI in property names, `enum` values, `const` values, and `pattern` regular expressions. The API compiles each schema into a grammar and caches it apart from message content, and cached schemas don't get the PHI protections that prompts and responses get. PHI should appear only in message content, where HIPAA safeguards protect it.